**When a store needs its own srt exclusion**

Only a store located inside a readable directory needs an exclusion under Anthropic Sandbox Runtime (srt) on Windows (alpha). The reason is that application directories in `AppData` are unreadable to sandboxed commands by default: one becomes readable when srt's list of readable directories names it, or when the user adds it. Although `AppData` contains data from every application a user runs, srt's exclusion list is limited to known stores.